**Is `anthropic-version` required on Get Invite? What value?**

It is optional on this endpoint. The Claude API's Get Invite call (`GET /v1/organizations/invites/{invite_id}`, part of the beta organization endpoints) retrieves an organization invite by ID and accepts `anthropic-version` as an optional header with a string value. The reference example includes it and sets it to `2026-10-21`:

```bash
curl https://api.anthropic.com/v1/organizations/invites/$INVITE_ID \
    -H 'anthropic-version: 2026-10-21' \
    -H "Authorization: Bearer $ANTHROPIC_API_KEY"
```

If you want your request to match that example, send the header as `anthropic-version: 2026-10-21` next to the `Authorization` header that carries your API key.